A workspace with 30-day retention enabled can call Claude Opus 5.6 even when the organization's Legacy ZDR arrangement doesn't cover the model. Legacy ZDR is any zero data retention arrangement other than Enterprise Frontier Safeguards ZDR. The setting takes effect for the entire workspace. A workload that depends on Legacy ZDR therefore has to stay in a different workspace, and it has to run on a model that doesn't require retention.